**First time setting up a recurring Claude agent. Is there a "run now" so I can check my config works before letting cron take over?**

There is: a manual run. For Claude Managed Agents scheduled deployments (beta, header `managed-agents-2026-04-01`), `POST /v1/deployments/{deployment_id}/run` creates a session immediately and writes a deployment run record with `trigger_context.type: "manual"`. It works even while the deployment is paused, so you can hold the schedule back while you test. In the Python SDK:

```python
client.beta.deployments.pause(deployment.id)
client.beta.deployments.run(deployment.id)
# once the result looks right
client.beta.deployments.unpause(deployment.id)
```

This is not a dry run, because a session really is created. Manual runs also don't emit `deployment_run.*` webhook events.